"Get oriented in a new repository" is an entry in the Claude Code prompt library, a collection of example prompts to copy and adapt. It asks for a high-level picture of the project:

```text
give me an overview of this codebase: architecture, key directories, and how the pieces connect
```

A companion entry, "Find where something happens", handles a narrower need by asking for the location of one behavior:

```text
where do we validate uploaded file types?
```

Change the behavior in the second prompt to whatever you're looking for.